**Port and transport of the `ide` MCP server (Claude Code JetBrains plugin)**

The `ide` server, the local MCP server run by the Claude Code JetBrains plugin, listens on an ephemeral port assigned by the operating system. That port is not configurable. Its transport is unencrypted `ws://`. On loopback, TLS would not add protection against a local attacker, because any process able to capture the traffic can also read the auth token from the lock file where the plugin stores it.